Kashyap Coimbatore Murali's Claude Code ROI guide (`claude_code_roi_full.md` in the anthropics/claude-code-monitoring-guide repository) compares three subscription plans. Claude Pro costs $20/month with 1x usage limits and suits individual developers who want a predictable cost. Claude Max 5x costs $100/month with 5x limits and is aimed at heavy users, at 50-200 Claude Code prompts per 5 hours. Claude Max 20x costs $200/month with 20x limits and is aimed at power users, at 200-800 Claude Code prompts per 5 hours. The guide adds that annual discounts may be available for subscription plans.